**`compact_20260112` in a summary-only chat function (Python)**

`compact_20260112` is the edit that enables threshold compaction, a beta Claude API feature. Sent on every turn with a 100,000-token trigger, it lets a chat continue from the summary alone. Saving the whole `response.content` retains any `compaction` block with no special handling.

```python
response = client.beta.messages.create(
    betas=["compact-2026-01-12"],
    model="claude-opus-5-6",
    max_tokens=16000,
    messages=messages,
    context_management={
        "edits": [
            {
                "type": "compact_20260112",
                "trigger": {"type": "input_tokens", "value": 100000},
            }
        ]
    },
)
messages.append({"role": "assistant", "content": response.content})
```